**The `hooks` field in a marketplace plugin entry**

`hooks`, when written on a plugin entry in a Claude Code `marketplace.json`, must be an inline object whose keys are hook event names and whose values are matcher arrays. A file path or an array in that position is not accepted: Claude Code reports an error for the plugin, such as `not yet supported in a marketplace entry`. Hooks kept in files go in the plugin's own `hooks/hooks.json` or `plugin.json`.